`"type": "agent_with_overrides"` marks an `agent` value that customizes a single session in Claude Managed Agents (beta). An agent is a persisted, versioned object holding a model, system prompt, tools, MCP servers and skills. Overrides supplied in this form stay inside the session being created. The agent resource is left unmodified, and no new agent version appears. In Python:

```python
session = client.beta.sessions.create(
    agent={
        "type": "agent_with_overrides",
        "id": agent.id,
        "model": "claude-opus-5-6",
    },
    environment_id=environment_id,
)
```

Here `claude-opus-5-6` replaces the agent's model for this session alone.